Next week a translation agency starts giving real manuscripts to its typesetting agent. So far the developer has run only throwaway tests, and the question of how much network the agent's pods get is still on the to-do list, marked "decide later."

On self-hosted Claude Managed Agents, decide now. `egress.mode` in `cma-values.yaml` controls what sandboxes can reach, with the values `closed`, `gateway` and `publicInternet`. After a change to or from `closed` or `gateway`, existing sandboxes stop working. Replacing them deletes their `/workspace` files.

With three modes, any switch involves `closed` or `gateway` on at least one side, so every switch carries this cost. While only test sessions exist, nothing of value is lost. Once typeset chapters sit in `/workspace`, the same change removes them. Pick the narrowest mode in which the agent's commands work, and apply it before real sessions run.